A Python script assembles a morning newsletter by asking Claude to search for AI news. On some days the search work is left incomplete, and the author wants the script to pick up where Claude stopped.

With the Anthropic Python SDK, the script checks for `stop_reason == "pause_turn"`, which the Messages API returns when its server-side tool loop reaches the iteration limit. It then resends the original question followed by Claude's partial content, with identical tools. This pattern applies to requests without Resumable Messages (beta):

```python
client = anthropic.Anthropic()

response = client.messages.create(
    model="claude-opus-5-6",
    max_tokens=4096,
    tools=[{"type": "web_search_20250305", "name": "web_search"}],
    messages=[{"role": "user", "content": "Search for latest AI news"}],
)

if response.stop_reason == "pause_turn":
    messages = [
        {"role": "user", "content": "Search for latest AI news"},
        {"role": "assistant", "content": response.content},
    ]
    continuation = client.messages.create(
        model="claude-opus-5-6",
        max_tokens=4096,
        messages=messages,
        tools=[{"type": "web_search_20250305", "name": "web_search"}],
    )
```

The `messages` list ends on the assistant message, and `response.content` is passed without edits.